An employment lawyer who has started helping with prompts opens one plugin's folder and cannot tell where a task's instructions live or which file lists the outside servers it talks to.

In the `anthropics/claude-for-legal` repository, the marketplace manifest `.claude-plugin/marketplace.json` has one entry per plugin, and each first-party plugin directory follows this layout:

```
<plugin>/
  .claude-plugin/plugin.json
  .mcp.json
  CLAUDE.md
  README.md
  skills/<name>/SKILL.md
  agents/<name>.md
  hooks/hooks.json
```

The task instructions he wants are skills, stored one per directory as `SKILL.md`. The servers are in `.mcp.json`, which names the MCP servers the plugin connects to. `plugin.json` is the plugin manifest, with name, version, description and author. `CLAUDE.md` is a practice-profile template, `README.md` holds the per-plugin docs, and `agents/` holds subagent definitions. He should not be surprised if `hooks/hooks.json` is nearly blank, since most plugins ship it as an empty stub.